"AI agents in the Enterprise," a webinar from Anthropic and Box, included a topic on how Box was using Claude, Anthropic's AI model, to power enterprise AI agents. The webinar's description named metadata extraction and search as example use cases and indicated there were others, with the wording "metadata extraction, search, and more." Box's CTO, Ben Kus, was among the featured speakers.